**What does "tlog-tiles" mean? It came up while I was scoping a verifier for Access Transparency.**

[C2SP tlog-tiles](https://c2sp.org/tlog-tiles) is an open specification for serving a transparency log, an append-only record whose operator signs a summary each time it grows. Under the spec, the log is published as signed checkpoints (those summaries) plus static, cacheable tiles of hashes and entries. Clients fetch the hashes and compute every proof themselves.

For your scoping, the useful part is that Anthropic's Access Transparency log follows the C2SP tlog-tiles format. Tooling built for that standard can parse the log's checkpoints, tiles and proofs. The log is read through the Compliance API and is in beta, so its endpoints and response shapes can change.